# Decision guide: choosing a Claude Agent SDK feature for an interactive agent

Four Claude Agent SDK features sound related when an agent runs behind a live interface, but each answers a different need. The guidance applies to both the Python and the TypeScript SDK.

**The user should see text and tool calls as they are generated.** Turn on partial message streaming by setting `include_partial_messages` (Python) or `includePartialMessages` (TypeScript) to true. The SDK then yields stream events in addition to the usual `AssistantMessage` and `ResultMessage`.

**The user should be able to stop Claude mid-response, or add an image.** This need is met by sending messages to a running agent. That capability lets an application interrupt Claude's response or attach an image to a message. Partial message streaming concerns what flows out of the agent, while this capability concerns what the application sends in.

**The program needs data in a predictable shape.** Structured outputs return typed JSON responses from the agent. If streaming is enabled at the same time, the JSON visible in the stream is unvalidated, and the validated version exists only in `ResultMessage.structured_output` at the end.

**The developer needs to decide what the agent may act with.** Permissions control which tools the agent can use. Streaming reveals a tool call as it starts and as its input arrives, but limiting the tools is the job of permissions.

As an example, a tool that scans a codebase for TODO comments might stream status lines such as `[Using Grep...]`, offer a stop button that interrupts the response, govern its tools through permissions, and read its final typed list from `structured_output`.